**`cowork_metrics` in List User Activity**

`cowork_metrics` (type `AnalyticsCoworkMetrics`) reports a single user's Cowork activity in the response of `GET /v1/organizations/analytics/users`, available on the Claude Enterprise plan with the `read:analytics` scope. Among its fields, `action_count` is tool actions completed in Cowork sessions, `connectors_used_count` is total connector invocations, and `dispatch_turn_count` is completed turns of Dispatch, the background agent. `distinct_connectors_used_count` counts distinct connectors used; it is approximate (typical error under 2%) in date-range mode, enabled by `starting_date`, and null on aggregated rows where a distinct count cannot be computed.